**Returning a generated file or an external record from a custom tool**

Some custom tools built with the Claude Agent SDK write a report, and others look up a record in an external system. Output like this has an identity as well as a body, so the handler labels it with a URI and includes the actual content in the result. The content block made for this job is the `resource` block. Text content goes in `text`, and base64 binary content goes in `blob`, which only the TypeScript SDK passes on; Python drops it with a logged warning.

```python
return {
    "content": [
        {
            "type": "resource",
            "resource": {
                "uri": "file:///tmp/report.md",
                "mimeType": "text/markdown",
                "text": "# Report\n...",
            },
        }
    ]
}
```